`products[]`, `api_key_ids[]` and `workspace_ids[]` narrow reads from both endpoints of Claude Platform's Usage and Cost Analytics API, `/v1/organizations/analytics/usage` and `/v1/organizations/analytics/cost`. The product values for API traffic are `messages_api`, `message_batches_api` and `managed_agents_api`.

```
GET /v1/organizations/analytics/usage
  products[]=messages_api
  workspace_ids[]=<workspace id>
```

Key and workspace filters help where projects are already separated that way. Where they are not, per-project keys or workspaces are a prerequisite for measurement.